# Decision guide: which distribution route fits your Claude Code plugin?

A finished Claude Code plugin can reach other people in three ways. Two of them count as publishing, which means listing the plugin in a marketplace: a JSON catalog that names plugins and says where to fetch each one, so that people install by name and receive updates. You can operate that marketplace yourself or submit to Anthropic's directory. The third route skips publishing. Pick by asking who needs to install the plugin.

**Only a few people you can contact directly.** Send them the plugin folder or a `.zip` of it. The folder is all you need. Nobody beyond those recipients can install it, and no updates reach them automatically, since they run the copy you sent.

**A team, or anyone with access to your repository.** Run your own marketplace. This takes a git repository or other host containing `.claude-plugin/marketplace.json` with your plugin listed in it. Whoever can reach the repository can install, so a private repository that your team can clone works. Users install by name and update with a command; automatic updates are off.

**People on claude.ai or in Cowork.** Submit to Anthropic's directory. You need a GitHub repository that holds the plugin and a paid claude.ai plan to submit from. People add the plugin on claude.ai or in Cowork, and account sync also loads it into their Claude Code sessions. Updates arrive automatically once the version you push has been published.

When you compare the routes on updates, remember where the switch lives. Auto-update, which fetches new plugin versions in the background, is set per marketplace and on the user's side.